**Finding patterns in scattered customer comments**

Hundreds of comments spread over support tickets, survey answers and interview notes are hard to compare by hand, and meaningful patterns get lost among the noise. A product team can hand that whole collection to Anthropic's Claude app. Because every source is read together, recurring themes and pain points show up across all of them. The result comes back as a data workbook, such as an Excel file, that makes the qualitative feedback actionable.